Fatima teaches a programming course and uses Claude Code to draft exercises. She wants it to stay away from one site full of outdated answers and to check with her before it opens a certain forum.

Permission rules for WebFetch, the Claude Code tool that looks things up on web pages, handle both wishes. A `WebFetch(domain:...)` rule in `deny` blocks a domain, and the same kind of rule in `ask` requires a prompt:

```json
{
  "permissions": {
    "deny": ["WebFetch(domain:old.example.com)"],
    "ask": ["WebFetch(domain:forum.example.com)"]
  }
}
```

To turn the tool off altogether, she adds plain `WebFetch` to `deny` or sets `CLAUDE_CODE_DISABLE_WEB_FETCH` to `1`.

These steps don't seal off the web. Outside the sandbox, if Bash is allowed, Claude can still reach any URL with `curl`, `wget` or other tools.